Fatima is the Primary Owner of her consultancy's Claude Enterprise organization. Six graduates start next week, every existing place is taken, and she wants room for them before she sends invitations. She needs to purchase seats, which an Owner or Primary Owner does this way:

1. Log in with the Owner or Primary Owner account.
2. Go to Organization settings > Organization and access.
3. Click "Manage" under Total seats.
4. Click "Add or change seats."
5. Enter the number of seats to add, six in Fatima's case.
6. Review the changes and the prorated charge.
7. Click "Confirm & purchase."

The prorated charge covers the remainder of the billing cycle and is charged immediately, so step 6 is where Fatima checks the amount before finalizing.